**Am I right that whatever `/code-review` reports with a score of 80 or more is generally worth taking seriously?**

Yes, that matches what the README of Anthropic's Code Review Plugin says. Each issue gets a confidence score from 0 to 100, and the README's tip is that "Issues ≥80 are usually correct". It also advises trusting the filtering, on the grounds that the threshold prevents noise. Note the word "usually": the claim is not that every high-scoring issue is real. The same README recommends treating the agents' findings as a starting point for human review.